Two mistakes in custom loop code can execute tool calls from a response that didn't match its schema, an outcome that models later than Claude 5.5 can report as `schema_enforcement_failed`. The first affects TypeScript and PHP users of the beta Claude SDK tool runner: passing that turn as the final message to `pushMessages()` or `setMessagesParams()` causes the runner to run its calls, so omit it. The second is running a call yourself without looking at why the turn ended. Proceed only once you have verified a stop reason of `tool_use`.